**Briefing: the FDE App plugin in the Claude marketplace**

FDE App is a plugin listed in the Claude marketplace at claude.com/marketplace/plugins/ai-operations-consultant. The address uses the words "ai-operations-consultant", while the name shown on the listing is FDE App. FDE stands for Forward Deployed Engineer, and the listing presents the plugin as "a Forward Deployed Engineer in your own Claude or Codex."

The listing names three kinds of work that the plugin does for a company:

- It maps how the company really runs.
- It ranks what slows the company down.
- It plans, values and rolls out improvements.

**What is included.** The plugin comes with one connector and six named components. The connector is called "Fde App", and it connects to fde.digitaloperationsinstitute.com. The six components are consult, help, map, plan, scope and start.

**How a company gets set up.** According to the listing, setup belongs to the start component. It sets up the company, takes the first evidence and shows a first useful result. The listing gives four forms that this first evidence can take: a few sentences, a call transcript, SOPs (standard operating procedures) or an export. A user who has only a short written description of the business therefore has something that start accepts, as does a user who arrives with a recorded call in transcript form or with existing procedure documents.